**Decision guide: Claude says the bank is already linked**

Personal Finance in Claude (in beta on Pro, Max, and Ultra plans, US only) links banks through Plaid, a network that connects apps to banks. Linking starts from "Link another account," which is at the top of the page on the web and Claude Desktop, and behind the gear icon in the top right of the page on iOS and Android. If you pick a bank that is already linked, Claude offers three options.

**You want to add an account at this bank, or fix the bank.** Choose "Switch to the new link." The new sign-in replaces the old one, and Claude then reads only the accounts you shared this time. Share every account you want Claude to read, including those you shared before, because an account left out of the new link is no longer read.

**You don't want to change anything.** Choose "Keep it as it is." Claude keeps the existing link and links nothing new.

**You have a second login at the same bank**, such as a joint or business account. Choose "Keep both." An account that appears under both logins is counted once when the bank shows it the same way under each login. If the bank shows it differently, it may be counted twice in your totals.

A separate limit applies to the number of banks: Personal Finance allows up to 16 linked banks. After you reach that limit, you have to unlink a bank before you can link another one.